The term-and-duration check in triage-nda, the NDA screening skill of Anthropic's Legal plugin (anthropics/knowledge-work-plugins), looks at two periods. For the agreement term, it wants a period reasonable for the business relationship and treats 1-3 years as standard. For confidentiality survival, the time obligations last after termination, it treats 2-5 years as standard, with trade secrets possibly longer. The check also says to avoid indefinite or perpetual confidentiality obligations, with an exception for trade secrets, which may warrant longer protection.